A document left only on disk has been neither seen nor checked, because the person reads the reply, and every delimited block and outbound check lives there. For that reason, each document must appear complete in the reply itself. An additional Word or Excel copy is acceptable, a `.txt` copy is not, and a file can never stand in for the reply. Claude receives this instruction from the `trade-study-report` skill in Claude for Manufacturing.